EFS, short for Enterprise Frontier Safeguards, is a beta Zero Data Retention offering for Claude that requires customer-owned storage, meaning a bucket in your own cloud account. A workspace that stops using customer-owned storage therefore leaves EFS. After you stop using a bucket, delete its storage destination if you can. When deletion isn't possible, talk to your Anthropic account team before you remove Anthropic's access to the bucket. That conversation is needed even when everything in the bucket is past the retention period.